**Is the intake summary advice?**

After a first meeting, a restaurant owner gets a one-page write-up from an advisor he is considering. It lists his accounts, his funds and a total. He looks for a suggested mix of investments or a price for the advisor's services and finds neither.

That is how the document is meant to read when it follows the prospect summary template in the prospect-intake skill of Anthropic's Claude for Financial Advisors plugin. The template closes with this note:

> *This confirms what was received and reviewed. It is not an investment proposal, allocation recommendation, fee quote, or performance projection — those come separately once the full proposal is built.*

The summary records only what was handed over and examined. Recommendations, fees and projections reach him separately, once the full proposal has been built. Under the plugin's design, Claude gathers and organizes information, while the advisor makes the recommendation and gives the advice.